The plaintiff framing in the litigation-legal plugin's cold-start-interview skill (GitHub repository anthropics/claude-for-legal) applies to users who bring claims for individuals or businesses. Risk calibration here is about case value, contingency economics, client expectations and statute-of-limitations exposure. Demand letters are assertions that the user drafts and sends, and discovery is offensive. Settlement-authority conversations take place with the client, not with a GC (general counsel) or board. For a plaintiff-side firm associate, partner review replaces GC escalation.